`org_ip_restriction_deleted` is the Compliance API activity for a deleted organization IP restriction, returned by `GET /v1/compliance/activities`. Its optional `ip_range` field names the range removed from the IP allowlist, e.g. "192.0.2.0/24". Its optional boolean `ip_range_active` describes the range's state before removal: true when it was active on the allowlist, false when it was saved but inactive. Both fields are absent for activities recorded before they were added.